Priya handles orders for a tea importer and has just decided to let Claude help with shipping. Before she begins, she wants to know how Claude gets access to her shipping account and whether she will be asked to log in again for each parcel.

For the Shippo connector for Claude, the answer is a single sign-in. Shippo is multi-carrier shipping software that reaches USPS, UPS, FedEx, DHL, and 40+ more carriers, and users of its connector sign in once with Shippo over OAuth, a standard for authorizing one application to access an account held at another service. Priya selects "Add to Claude" on the Shippo listing in the Claude marketplace and completes that sign-in. The connector's tasks, such as comparing rates, buying labels and tracking packages, then run against her Shippo account.